**Token savings on Claude Opus 5.6 without disabling thinking: possible? This is my current Python call.**

```python
client.messages.create(
    model="claude-opus-5",
    max_tokens=16000,
    thinking={"type": "disabled"},
    messages=[{"role": "user", "content": "..."}],
)
```

Yes, through the effort level, which controls how much the model thinks. Claude Opus 5.6 always has thinking on and returns a 400 error for the `"disabled"` type, so a lower effort level takes over the job of saving tokens. Change the model ID, delete the `thinking` argument and add `output_config`:

```python
client.messages.create(
    model="claude-opus-5-6",
    max_tokens=16000,
    output_config={"effort": "low"},
    messages=[{"role": "user", "content": "..."}],
)
```

`low` is the lowest of the five levels and sits below the default, `medium`. It minimizes thinking on Claude Opus 5.6 without turning it off.